**Where does my code find out that someone just typed something in the Zoom meeting chat?**

In `onChatMsgNotification`. This callback belongs to `IMeetingChatCtrlEvent`, the Zoom Meeting SDK's chat event interface, and is called when a new chat message arrives. It receives two arguments: `IChatMsgInfo* chatMsg`, the message object, and `const zchar_t* content`. The Windows example in the Zoom plugin for Claude (anthropics/knowledge-work-plugins) reads nothing until it has confirmed that both pointers are non-null. Here is a shortened form of its handler, in a listener class called `MeetingChatEventListener`:

```cpp
void MeetingChatEventListener::onChatMsgNotification(
    IChatMsgInfo* chatMsg,
    const zchar_t* content
) {
    if (chatMsg && content) {
        const zchar_t* msgContent = chatMsg->GetContent();
    }
}
```